**Q: Our report has a product called `chat_cowork_unified` that I've never seen. I assumed all chat usage lands under `chat` and all Cowork usage under `cowork`. Is this double counting?**

It replaces those values for certain members. In the `product` field of the legacy Claude Enterprise report `GET /v1/organizations/analytics/usage_report`, `chat_cowork_unified` stands for Chat and Cowork unified, which means Cowork's features inside claude.ai chat. When a member has it turned on, that member's chat and Cowork usage is reported under `chat_cowork_unified` instead of `chat` or `cowork`. A query filtered to only `chat` or `cowork` will therefore miss that usage. The value is accepted as a filter only where Chat and Cowork unified is available. The `product` field is populated with `group_by[]=product`, and the API key needs the `read:analytics` scope.